Before a publishing house's engineers spend time on a new piece of infrastructure for their manuscript-editing tool, their manager wants two answers. The plan is to hold Claude's safety data in a bucket that the company owns, and the manager asks what release stage that capability is in and which terms govern it.

The capability is customer-owned storage, part of Enterprise Frontier Safeguards (EFS) on Claude Platform. It keeps a workspace's Sealed Safety Data in a bucket in the customer's own cloud account. EFS is in beta, so the engineers should record it that way in their plan.

As for terms, EFS is available under the customer's agreement with Anthropic. Examples are the Internal use only terms, the Commercial Terms of Service (anthropic.com/legal/commercial-terms), and the Service Specific Terms (anthropic.com/legal/service-specific-terms). The manager should read the agreement that the publisher has with Anthropic.